**Q: We'd like Claude Tag to be able to spin up a VM in Google Cloud and run scripts as one of our service accounts. Any reason not to grant that?**

Yes, leave that out. With a Claude Tag Google Cloud identity connection, neither the federated identity nor the service account Claude acts as should hold any permission that lets Claude run its own code as a service account, and a virtual machine is the typical case. Code running that way could obtain a Google credential that works outside Claude.

The warning applies to both forms of the connection, whether roles go directly to the federated identity or to a dedicated service account. Review the roles you plan to grant for permissions such as `iam.serviceAccounts.actAs` and `aiplatform.customJobs.create`.